**Agent access in Claude Tag**

Agent access is what Claude Tag can reach in a Slack channel. It comes from the connectors, repositories, and plugins an admin applies to that channel, to its workspace, or to all of Slack, either directly or through a bundle. The admin configures it once, and everyone in that scope can use it immediately. The capability doesn't change with who asked, though it does vary by channel: a request in `#platform-eng` can accomplish more than the same one in a general channel.